**How does Managed Agents know which token belongs to which MCP server? And is there a route that skips vaults altogether?**

The URL links them. In Claude Managed Agents, a vault's MCP credentials (types `mcp_oauth` and `static_bearer`) are keyed by `mcp_server_url`. When the agent connects to a server at that URL, the token is injected automatically. The agent definition only declares the server and has no auth field:

```json
{
  "mcp_servers": [
    { "type": "url", "name": "linear", "url": "https://mcp.linear.app/mcp" }
  ]
}
```

You store a credential for the same URL in a vault and pass the vault's ID in `vault_ids` at session creation. No alternative route exists, because vault MCP credentials are the only way to authenticate MCP servers in Managed Agents.